**Q: Has Chronograph's CEO said anything publicly about why he wants to work with Anthropic long term?**

He has, in Anthropic's case study on the company. Charlie Tafoya is Co-Founder and CEO of Chronograph, the private equity portfolio monitoring platform that uses Claude Enterprise. He pointed to safety first: "Anthropic's commitment to AI safety makes them the partner we want for long-term LLM implementation across our company and client use cases." LLM stands for large language model.

Tafoya also named a specific offering: "Claude for Financial Services enables us to provide seamless, secure data exchange for our mutual clients within a trusted technology ecosystem."